Parallel solver agents working on one olympiad problem are given varied starting angles. One may generalize, relying on the inventor's paradox that more structure is sometimes easier, while another drops a condition to find where the statement turns trivially false. The remaining options are working backwards, asking what symmetries exist, induction, the extremal case, an invariant or monovariant, and small cases tested beyond n=3. These starting angles come from Anthropic's math-olympiad skill (repository anthropics/claude-plugins-official), which refers to `references/solver_heuristics.md` for them.